# Worked example: a manual patch to the Anthropic SDK for C#

Suppose a developer wants to make a small code change to the Anthropic SDK for C# and contribute it to the GitHub repository anthropics/anthropic-sdk-csharp. The repository's CONTRIBUTING.md supplies the commands and conditions that apply along the way.

Starting from a fresh local copy, she prepares the environment by running the bootstrap script and then the build script:

```sh
$ ./scripts/bootstrap
$ ./scripts/build
```

After this pair of commands, the required dependencies are installed and the SDK is built.

Next she edits a file. Because most of the SDK is generated code, meaning code produced by a generator program, there is a good chance that her file is one the generator writes. Her change counts as a manual patch. CONTRIBUTING.md says such modifications "will be persisted between generations", so the patch survives when the code is regenerated. It also cautions that merge conflicts may arise between manual patches and the generator's changes, so a later generation could clash with her edit.

To run the repository's tests against her change, she uses the test script:

```sh
$ ./scripts/test
```

Contributing the patch carries one agreement. Under CONTRIBUTING.md, anyone who contributes to the repository agrees that the contribution is licensed under the Apache License, Version 2.0, which is found in the repository's LICENSE file. Her patch would fall under that license.